The hosted Sentry MCP server rejects a pasted Sentry API token stored in a Claude Managed Agents vault as a `static_bearer` credential. It accepts user tokens only as `Authorization: Sentry-Bearer`, and that credential type sends `Bearer`. The Sentry autofix quickstart therefore signs in with OAuth and says not to switch the credential type:

```bash
npm run sentry-login
```

If the quickstart's server exits with "no Sentry credential", this command never ran or ran against a different vault. Running it again replaces the old credential.